The `agent-memory-2026-07-22` beta header changes how memories are listed in a Claude Managed Agents memory store:

```
GET /v1/memory_stores/{memory_store_id}/memories
```

Results come back in a stable, server-defined order, and `order_by` and `order` are ignored. `depth` may be `0`, `1`, or omitted, and any other value returns a 400 error. `path_prefix` must end with `/`, and it matches whole path segments instead of a substring.